**Is Claude Sonnet 4.5 available anywhere after its retirement?**

*I'd understood that Claude Sonnet 4.5 vanished everywhere on November 30, 2026, but a friend says he still calls it on AWS. Is he mistaken?*

He may well be right. The November 30, 2026 retirement covered Anthropic-operated platforms, such as the Claude API and Claude Platform on AWS. Amazon Bedrock is partner-operated and keeps its own retirement schedule, and Claude Sonnet 4.5 is available on Amazon Bedrock (`bedrock-runtime`) as a deprecated model.

Deprecated means functional but no longer recommended, and deprecated models are likely to be less reliable than active ones. Check the Amazon Bedrock (`bedrock-runtime`) model table for the status there. Anthropic's recommended replacement for Claude Sonnet 4.5 is Claude Sonnet 5.6.